Correct answers can be lost to a limit in two ways on the Claude API: a model under pressure to finish may do worse work, and an enforced cutoff that fires leaves the task unanswered. Guarding against this starts with past runs, tallying the tasks a candidate value would have ended and the share of them that were right. The value then goes above what healthy tasks need and gets tested on the eval. The procedure applies to token, call and time limits alike.